An engineer at an event-ticketing company edits the server's settings file to disable automated session review and applies the change, yet the feature stays available. The company runs self-hosted Claude Managed Agents on Docker Compose, and the file correctly has `serve: false` under `risk_detection`.

The place to look is `.env`. Risk detection is the feature that reviews agents' recent sessions for risks, and on Docker Compose a `CMA_RISK_DETECTION__SERVE` line in `.env` takes precedence over the `serve` value in the settings file. While that line exists, editing the file doesn't decide the outcome. The engineer first resumes any paused agents that should run again, because the console can't resume them once the feature is off on the server. Then the engineer deletes the `CMA_RISK_DETECTION__SERVE` line and follows the Docker Compose restart step.